Cache-read multipliers express the price of a prompt cache hit or refresh as a fraction of a Claude model's base input price, and three of them are in use. The standard is 0.1x. Claude Opus 5.6, Claude Opus 5.5, Claude Sonnet 5.6 and Claude Sonnet 5.5 use 0.05x. Claude Fable 5.2, Claude Mythos 5.2, Claude Fable 5.1 and Claude Mythos 5.1 use 0.025x. Every other model, including Claude Fable 5 and Claude Mythos 5, stays at 0.1x, so the multiplier has to be checked model by model.